A backend engineer has been asked to put a simple interface on an internal tool, and he knows little about Vuetify. He worries that his coding agent will answer from whatever it remembers of the framework, and he couldn't tell an outdated answer from a correct one.

The Claude marketplace listing for Vuetify MCP, the official hosted Model Context Protocol server for Vuetify, names this case. It says to use the server "when an agent needs current Vuetify APIs instead of training-cutoff guesses." The listing gives four examples: install a Vite/Nuxt app the documented way, look up VBtn props, migrate a v3 project, or pull a v0 selection/form primitive before inventing one. The first two match his job. With the server connected, the agent has live access to the installation guides and component APIs and can check them before writing code.